Where should "act like a real estate lawyer" go? The developer of a bookkeeping tool for shop owners has glued that sentence onto the front of each uploaded sublease and isn't sure it belongs there.

Anthropic's legal summarization example gives the role its own place: the `system` parameter of `client.messages.create()` in the Claude API's Python SDK. The task instructions and the document travel together in a single `user` message.

```python
import anthropic

client = anthropic.Anthropic()

response = client.messages.create(
    model="claude-opus-5-6",
    max_tokens=16000,
    system="You are a legal analyst specializing in real estate law, known for highly accurate and detailed summaries of sublease agreements.",
    messages=[
        {"role": "user", "content": prompt},
    ],
)
```

In this call, `prompt` is one string holding what to extract, the output format and the agreement text. The bookkeeping tool can keep the `system` string constant while `prompt` changes with each upload.